Getting from an empty project to working Claude Managed Agents (beta) code involves several pieces: understanding how Agent configs differ from Sessions, drafting an agent config, configuring environments and tools, and building the session loop. Claude Code can take you through each of them in an interview and then hand over code you can run, written for your language. The interview starts when you enter `/claude-api managed-agents-onboard`, a subcommand of the `claude-api` skill.